Thinking on Claude Platform has stable status and is eligible for zero data retention, abbreviated ZDR. The feature is the work Claude does on a problem before it answers. Its ZDR eligibility comes with a qualification: restrictions apply to Covered Models. Eligibility of the feature therefore should not be read as unrestricted for a model in that group.